One limit concerns the traffic and another concerns the whole organization when Enterprise Frontier Safeguards (EFS, beta) is considered for Google Cloud's Agent Platform. Traffic with protected health information (PHI) has to be kept away from EFS, and no agreement with the cloud provider changes that. An organization finds EFS currently unavailable on this platform if its company holds an agreement of the same kind with Anthropic. In both cases the agreement is a Business Associate Agreement, or BAA.